Get effective organization settings, in Anthropic's Compliance API, places one condition on the key and one on the target. The Compliance Access Key must carry the `read:compliance_org_data` scope; without it, the request ends in 403 Forbidden. The organization named in `GET /v1/compliance/organizations/{org_uuid}/settings` must be one of the linked organizations that sit under your parent organization. Passing the parent organization itself does not work, because the parent is not a valid target.